Five things occupy context window space before any tool has run in a Claude API request that has both thinking and tools. Two are sent by the application: the tools configuration and the user message. Three are generated by Claude: thinking, a text response and a tool use request. Everything in the generated group is charged as output tokens, thinking included. This arrangement is the first turn architecture of thinking with tool use.